**Q: Whenever I ask an AI about my experiments, I get bland advice that could apply to any lab. Is that just how these tools are?**

Usually the missing piece is context. The Claude Academy course AI Fluency for Scientists (beta) explains that AIs tend to give generic answers unless they have context about your work.

Its section "Give AI the context and goals it needs" covers what an AI has to know to be helpful and how to make that context persist between sessions. By the end of that section you have an AI that already knows your research, your methods and your goals, plus five experiments to try with it. Before sharing that material, check what your institution, funders and data agreements allow.